**Q: Which FDA records can I actually dig through with Arca's plugin for Claude? I'm mostly after enforcement and inspection history.**

Enforcement and inspection material is well represented. For FDA records and FDA database research, the marketplace listing for Arca Life Sciences (Arca FDA, Trials & PubMed) names FDA warning letters, Form 483, FDA inspections, import refusals and enforcement reports. On the approval side it lists FDA approvals, drug approvals and complete response letters (CRL). It also names two FDA data sources, openFDA and Drugs@FDA. Searches cover the public records that Arca mirrors rather than every database in full, results carry citations to the original sources, and non-public FDA correspondence is out of reach.